**Q: We don't have any eval for our Claude app yet. Can't I just start `/claude-api hillclimb`, tweak the prompt a few times and eyeball whether the answers look better?**

No. Hill-climbing means improving an app round by round against a fixed measurement, and without an eval it is just editing and hoping. The `/claude-api hillclimb` flow stops at its first step when you say there is no eval script.

Run `/claude-api build-eval` first, which is the flow for building the eval. Come back to hill-climbing once you have two things: a script that runs your app against a fixed set of prompts and prints a score, and a baseline number from that script. The baseline is the starting point that your final result is compared against.